**Q: I've been wiring up channel permissions in Zoom Video Management and it looks like everything goes to a single URL with different verbs. Am I reading that correctly?**

Yes. All four operations under the Permissions tag of the Zoom Video Management API share the path `/video_management/channels/{channelId}/permissions`, according to the reference file in the Zoom plugin for Claude (Anthropic's knowledge-work-plugins repository). GET lists a channel's permissions, POST creates them, PATCH updates them and DELETE deletes them.

```
GET    /video_management/channels/{channelId}/permissions    listChannelPermissions
POST   /video_management/channels/{channelId}/permissions    createChannelPermissions
PATCH  /video_management/channels/{channelId}/permissions    updateChannelPermissions
DELETE /video_management/channels/{channelId}/permissions    DeleteChannelPermissions
```

Three of the operation IDs start in lowercase, and `DeleteChannelPermissions` is the one that starts with a capital letter.